ACME Mobile is the telecom example in Anthropic's GitHub repository anthropics/commerce-agents, kept under `examples/telecom`. It is a demo carrier built on fixture data, and it runs both the shopping agent and the merchant agent over one carrier catalog. The storefront, where the shopping agent works, compares plans in a matrix, answers upgrade questions from the signed-in account, shows a plan's service facts before that plan goes in the cart, and stages checkout.